Setting up a development environment for the Anthropic SDK for Java takes a single step that both installs every required dependency and builds the project. The build tool of the anthropics/anthropic-sdk-java repository is Gradle, and the repository's CONTRIBUTING.md tells contributors to perform this setup by running the following command:

```sh
$ ./gradlew build
```